**Case Study: Deciding Whether to Send Claude Less of Each Ticket**

A hypothetical software company routes support tickets with Claude Haiku 5.5 (`claude-haiku-5-5`), and keeping token counts low has become crucial. An engineer proposes sending only the ticket title and a brief description. All measured values below are invented.

| Metric | Full ticket | Title and brief description |
|---|---|---|
| Routing accuracy | 94% | 91% |
| Edge-case accuracy | 83% | 76% |
| Rerouting rate | 6% | 9% |
| Average explanation rating (1–5) | 4.3 | 3.7 |

The prompt efficiency criterion fits this situation: measure accuracy with varying amounts of context, and aim for at least 90 percent with just a title and short description. At 91 percent, the trimmed input passes.

Two general measures also hold up. Routing accuracy, meaning correctly routed tickets out of the total, stays inside the 90–95 percent that industry benchmarks often cite, a range that can vary with how complex the support structure is. The rerouting rate of 9 percent is under the 10 percent aim, though further from the 5 percent or less of top systems. These two belong to the common criteria that might be useful whether or not an LLM does the routing.

The failures appear among the standard criteria for LLM-based routing. On the test set of unusual or complex tickets, 76 percent misses the edge case goal of at least 80 percent. The explainability score, in which human raters judge the quality and relevance of Claude's explanations for its routing decisions, falls short of the average of 4 or higher sought on an example 1–5 scale.

The company kept the full ticket text and scheduled another trial with a longer description.